An administrator at a university lab has Claude Code authenticate through workload identity federation, where a token exchange takes place under a federation rule. She has just widened that rule so that it covers two workspaces, one for each research group, and she needs each group's runs to land in the right one.

Claude Code reads `ANTHROPIC_WORKSPACE_ID` for this. It holds the workspace ID for workload identity federation, and it should be set when the federation rule is scoped to more than one workspace, because it tells the token exchange which workspace to target.

It goes alongside `ANTHROPIC_FEDERATION_RULE_ID` and `ANTHROPIC_ORGANIZATION_ID`, two variables that are set together:

```bash
export ANTHROPIC_FEDERATION_RULE_ID="<rule-id>"
export ANTHROPIC_ORGANIZATION_ID="<organization-id>"
export ANTHROPIC_WORKSPACE_ID="<workspace-id>"
claude
```

Each group uses the same rule and organization values with its own workspace ID.